"Get embed code" provides code that places a published Claude chat artifact inside another website. It is used after you publish a legacy artifact, meaning one made in a chat, with "Publish" on a Free, Pro, Max, or Ultra plan. Paste the code into the other site, and in the Allowed domains field enter the websites that can embed your artifact, separated by commas.